Holding a spoken, back-and-forth conversation with Claude while it works on a task is possible in the new Claude experience, where every conversation supports voice mode. One product is an exception: it can take spoken prompts and convert them to text through dictation, yet voice mode isn't available in it. That product is Claude Cowork.